Anthropic's guide "Deploying Claude across your organization" addresses how early a Claude Cowork deployment can start on real tasks. In the chapter titled "Leveling up with Claude Cowork," it states: "Connecting the systems to get real work done is possible on day one." Connecting Claude to real work is also the first step of the adoption arc that the guide describes, ahead of getting one deliverable back.